**Saving scripts from SSH hosts and WSL**

A `.ps1`, `.js`, or `.bat` script on an SSH host or in WSL can be saved through Claude Desktop in a third-party (3P) deployment, while an `.exe` file can't, because programs and installers remain refused. Script files became permitted on 2026-12-15, with v19.28495.1. The permission depends on one setting: the value `all` in `remoteFileDownloads`.